**Organization-required plugins in the Claude Code Desktop app**

A plugin that your organization requires takes priority in the Claude Code Desktop app when names collide. It loads ahead of a same-named plugin passed with `--plugin-dir`. It also loads ahead of a same-named skills-directory plugin, meaning a plugin kept under `~/.claude/skills/` or a project's `.claude/skills/`. This rule is stated for the Desktop app specifically.